"Everything removed" is the message that a developer at a film post-production house wants to show once a wrapped production's claude.ai project is deleted. Before writing that label, she checks whether it would be true.

It would not. For Claude Enterprise organizations, the Compliance API's Delete project endpoint deletes a project in the new projects experience together with its remote sessions, its attachments and the memory Claude keeps for it. Six kinds of content can still be left behind:

- some remote sessions
- sessions from before an upgrade from a classic project
- some scheduled tasks
- published artifacts, and files on users' computers or self-hosted runners
- files that users uploaded
- some chats

A 200 response means the project itself is gone, so "Project deleted" is accurate, ideally with these six categories listed beneath it. The call needs a Compliance Access Key with `read:compliance_user_data` and `delete:compliance_user_data`.